**Who already passes trace context through MCP's `_meta`?**

*Before I write my own instrumentation, I'd like some real code to look at. Has anyone built this?*

Several projects have. SEP-414, the Model Context Protocol (MCP) proposal created on 2025-04-25 about OpenTelemetry trace context propagation, listed these existing implementations of the pattern:

- MCP C# SDK instrumentation
- MCP Python SDK instrumentation
- OpenInference MCP instrumentation for Python
- OpenInference MCP instrumentation for TypeScript
- Envoy AI Gateway
- Logfire
- ToolHive

The pattern in question is using the `_meta` field of MCP messages as the carrier for W3C Trace Context keys such as `traceparent`. The list reflects SEP-414 as it was accepted, since the proposal is preserved as a historical record.